An engineer on a veterinary booking app calls Claude over plain HTTP, with no SDK. She has a JSON description of the one field she needs from each owner's message, the pet's name, and has been pasting that description into the prompt text because she can't tell where else it belongs.

It belongs in `output_config.format`. That is where structured outputs, the Claude Platform feature that makes a response follow your JSON schema, read a raw schema. The format object has two parts: `"type": "json_schema"`, and a `schema` key holding the schema itself. She sends this body with `POST https://api.anthropic.com/v1/messages`:

```json
{
  "model": "claude-opus-5-6",
  "max_tokens": 1024,
  "messages": [{"role": "user", "content": "Can Biscuit come in on Friday?"}],
  "output_config": {
    "format": {
      "type": "json_schema",
      "schema": {
        "type": "object",
        "properties": {"name": {"type": "string"}},
        "required": ["name"],
        "additionalProperties": false
      }
    }
  }
}
```